**Reaching CI results from the editor**

A team running Playwright, or another automated test suite, may want to ask an AI agent about its CI results, its history of flaky tests or its manual test assets while staying inside the editor. Claude Code, Cursor and Codex are examples of such agents. According to its README, this is the group that TestDino Plugins, the official integrations for TestDino, is meant to serve.